**Q: I dropped MyComponent.tsx into client/components/custom/ in the email-agent demo (anthropics/claude-agent-sdk-demos). That's all it takes, right?**

Registration is a separate step in the demo's UI State and Components System. Open `client/components/custom/ComponentRegistry.ts`, import your component, and add it to the `componentRegistry` object under a string key. The existing Task Board is listed there in the same way:

```typescript
// client/components/custom/ComponentRegistry.ts
import { MyComponent } from './MyComponent';

const componentRegistry = {
  'my_component': MyComponent,
  'task_board': TaskBoard,
  // ... other components
};
```

Here the key is `'my_component'`. The demo's example action uses that same string as the `componentId` when it returns a component to render.